Tracking meetings as they start, end or change participants, feeding recordings into an automated processing pipeline, managing the user lifecycle, and pairing REST API calls with event-driven workflows (called skill chaining) are all things you can do by subscribing to Zoom events. Each subscription pushes notifications to your endpoint in real time. Guidance on setting these subscriptions up is in the subscriptions reference of the webhooks skill, part of the partner-built Zoom plugin in Anthropic's knowledge-work-plugins repository on GitHub.